Someone who wants to write structured documents, keep on top of tasks and grow a personal knowledge base directly from Claude can find a plugin for that on the Claude Marketplace. The one tagged "Notes & second brain" is Craft, and its entry among the Marketplace's plugin pages is located at claude.com/marketplace/plugins/craft.